**Q: Where should the worker process live if I spin up one sandbox per session and the agent has custom tools? Inside the sandbox or next to it?**

Inside. For Claude Managed Agents self-hosted sandboxes (beta), the sandbox-per-session pattern serves custom tools by running the SDK worker within the sandbox itself. Custom tools are the ones your own code executes: the agent emits `agent.custom_tool_use` and waits for a matching `user.custom_tool_result`.

Among the prebuilt workers, it has to be the SDK worker, `EnvironmentWorker`, which the Python, TypeScript and Go SDKs provide. The `ant` CLI worker can't register a custom tool implementation. Running in the sandbox also defines what your tool can touch: the internal services, credentials and network egress configured for that sandbox, and nothing beyond them.